**When a second key starts signing transparency log checkpoints**

Checkpoints from the beta Access Transparency transparency log in Anthropic's Compliance API can gain a signer without losing the existing one. The ML-DSA-65 key `acf4766b` is an example: it signs alongside the ECDSA key `1dff5fe4` from February 5, 2027. In such a case the `log_keys` array of `GET /v1/compliance/transparency_log/keys` includes the newcomer after its signing has begun. No key is replaced here, so this is the addition of a key beside the current one and not a rotation.